A bug-tracker startup runs an agent that labels incoming issues one after another, with almost no waiting between requests. The developer wonders whether paying to keep the repeated context stored for longer would lower the bill.

For this traffic, prompt caching on the Claude API with the 5-minute duration is the cheaper setting. Prompt caching stores a repeated prompt prefix for cheap rereading, and a 1-hour entry costs more to write than a 5-minute one. On Claude Sonnet 5.5 the list prices are $2.50 USD per million tokens for a 5-minute write and $4 USD for a 1-hour write.

Anthropic measured a 20-issue triage job on Claude Sonnet 5.5. With no pauses, the 5-minute setting averaged 19% less than the 1-hour setting, close to the roughly 20% that the write prices predict. With 2-minute pauses it cost 21% to 24% less in every run.